# Troubleshooting after switching Claude Desktop on 3P to Claude Models on Google Cloud (Anthropic managed)

**Claude Code outside Claude Desktop won't start.** A connection saved in the Enterprise Admin Console for this provider isn't used by Claude Code outside the app. Claude Code takes the provider and credentials that the computer sets, and it doesn't start when the computer sets no provider.

**The Claude for Microsoft 365 add-in doesn't connect.** The add-in can't connect through this connection.

**Model settings disappeared in the console.** Changing **Inference provider** clears the **Models** settings. Whatever your authentication method, enter the settings you still want and update any permission policy that selects models. Every method except a helper script needs at least one full model ID, such as `claude-sonnet-5-5`.

**Turns in the Claude tab fail behind your proxy.** From Claude Desktop 19.39161.1, Manual mode sessions ask the provider to review shell commands. A proxy that refuses such requests can make turns fail, so have it pass each request through unchanged.

**A shell command didn't run and nobody was asked.** A command that the Manual mode review flags is stopped without a prompt. When there is no verdict, `builtinToolPolicy` applies: the command runs by default, but Claude can refuse it if the request's content prevented the review, as with a request that was too long. With `Bash` set to `"ask"`, Claude asks the user first when a command has no verdict.

**A Code session in Windows Subsystem for Linux (WSL) is refused.** Claude Desktop refuses WSL sessions with gcloud sign-in or a credentials file, so switch to a helper script. In-app Google sign-in works in 20.10192.0 or later with **Google OAuth scopes** empty, giving Claude Code in the distribution the user's short-lived access token. An earlier version can refuse to start the session.